# Troubleshooting `sshHostCommands` in Claude Desktop

`sshHostCommands` is the settings key for Claude Desktop SSH connections that get their host from a command. It is unset by default.

**The Edit tool fails with `Unrecognized field: sshHostCommands`.**
Claude Code versions before v2.1.307 refused an Edit tool change that put this key into a valid settings file. Open the file in a text editor and add the key there; those versions still load a file that contains it. If your terminal runs a newer Claude Code and you still see the error in Desktop, look at the Code tab's Claude Code version, because that is the one that counts there.

**The entry has no effect.**
Only the desktop app reads the key, and its scope is user or managed settings. For managed entries, Desktop uses one managed settings file or MDM policy on the computer. An administrator who delivered the key through server-managed settings has to move it, since Desktop ignores it there. Confirm the app version as well: the minimum is v3.6556.0 on macOS and Linux and v4.16336.0 on Windows, with a Claude account signed in.

**It works on a Mac but not on Windows.**
Besides the higher minimum version, Windows requires that Desktop connect through the OpenSSH client and that the entry's `command` start with the full path of the program.

**The connection lost its host after an edit.**
See whether the entry's `id` changed. Desktop stores the host under that value, so a new `id` starts the connection over without one. The existing machines aren't stopped, and Desktop can still connect to them. A valid `id` has at most 64 characters drawn from ASCII letters, digits, `.`, `_`, and `-`, begins with a letter or digit, and isn't shared with any other `sshHostCommands` or `sshConfigs` entry.